The Caffeine connector lets Claude work with Caffeine, an AI app builder, across five activities. Claude can create an app from a prompt, refine it by conversation, follow live build sessions, preview each draft, and manage every project in one place. Caffeine's listing in the Claude marketplace calls Claude, in this role, "your hands-on build partner."